A composer scoring a short film knows exactly where she is stuck: the middle scene needs a transition that she has not found. A colleague has recommended an AI tool, but she has never used it and has no idea what it does well. She wonders whether to give it the scene anyway.

Claude Academy's AI Fluency for Creative Work course places a step called Platform Awareness at this point. It is the second component of Delegation, after Problem Awareness (being clear on the problem you are actually solving) and before Task Delegation (assigning the work). The reason for it is simple: you cannot decide what to hand to a tool you do not understand. The composer has finished the first step, so her next job is to understand the tool, and the assignment comes afterwards.